**Our engineers are tired of pasting security findings into tickets by hand. If we used Rubrik Code Guardian, would every finding become a ticket?**

The feature as described is narrower than that. Rubrik Code Guardian's Claude Marketplace listing describes remediation tickets as turning confirmed critical issues into tracked tickets, so the issues it names are those that are both confirmed and critical. For those issues the feature addresses your complaint directly: the listing says fixes move forward without manual copying. Rubrik Code Guardian is an AI code security service, powered by Claude, for security and engineering teams.